**`organization_id` and rate-limit accounting**

`organization_id`, when passed on a read in the Claude Enterprise Plugins API, does not decide whose rate limit is charged. The read counts against the organization in which the key was created. For a key that has no organization of its own, the parent organization's limit is the one used. More generally, Plugins API limits are tallied across all of an organization's keys, and they are kept apart from the organization's other Admin API limits.